**Q: We already use Claude through Amazon Bedrock. I assume the code in Anthropic's commerce agent blueprint will deploy there too, without us moving platforms?**

A: That's correct. Anthropic says the code in its commerce agent blueprint, which holds reference implementations of a shopping agent and a merchant agent, deploys where you already build with Claude. Amazon Bedrock is one of the platforms it names. The others listed are the Claude API, Microsoft Foundry and Google Cloud Vertex AI, so a team building with Claude on any of those four can deploy the blueprint's code there.